A freelancer has two files sitting in her downloads folder, an Apple key and a Firebase JSON file, and she wants to know which parts of the notification setup Claude can take off her hands. The credentials skill in the OneSignal plugin for Claude Code draws that line. It uploads an APNs .p8 key, a Firebase FCM service-account JSON, or a web Site URL to OneSignal. For other items it provides guided setup: Safari certificates, the SPF, DKIM and DMARC DNS records for email, and SMS sender registration. Both of her files are therefore in the upload group. She can start with a prompt the plugin's listing suggests, "Upload my APNs .p8 key to OneSignal", and Claude picks the right skill for the request.